When a parking garage operator's Claude-based assistant explains monthly passes, the developer cannot tell which of the pasted help paragraphs it relied on. The paragraphs have no names, so there is nothing for a reply to point to.

Labels solve that. Give every knowledge base entry, meaning each piece of reference text in the prompt, an `<id>` and a `<title>` next to its `<content>`:

```text
<entry>
  <id>4</id>
  <title>Renew a monthly pass</title>
  <content>1. Open the Passes tab
2. Choose Renew</content>
</entry>
```

Then request a slot for the citation in the response format, such as `<kb_entry>Knowledge base entry used</kb_entry>`.

Anthropic's IT support example of retrieval is built this way. There Claude identified the entry it had used in "ID: title" form, writing `<kb_entry>1: Reset Active Directory password</kb_entry>` for a forgotten password and `<kb_entry>2: Connect to VPN</kb_entry>` for a question about working from home.